**`AssumeRoleWithWebIdentity` events after revoking Claude Tag sessions**

An `AssumeRoleWithWebIdentity` event in CloudTrail records a sign-in to a Claude Tag AWS role, so it shows whether a revocation held. After revoking the role's sessions, give CloudTrail a few minutes to record new events. Search the US East (N. Virginia) region or a multi-region trail for such an event on the role that succeeded after the revocation. Finding one means you should check that new sign-ins were really stopped, then revoke the sessions again.